An organization's Bash sandboxing policy confines Claude's shell commands in Claude Code, but a command entered by the developer is usually treated differently. Most sessions, though not all, run such a command without the sandbox, so the policy's limits may not apply to it. Administrators planning a rollout should count these among the exceptions. They are called typed commands: the ones a developer types after `!`.